A translation agency hires a freelancer to build a simple page of company-approved Claude add-ons and plans to hand over a key that "only reads". Before sending it, the agency's developer asks how far reading goes.

Further than the page needs. In the Plugins API for Claude Enterprise organizations, `read:plugins`, `read:org_audit` and `read:compliance_org_data` can each download the files of plugins in members' personal marketplaces, including files that claude.ai's admin settings do not show. A `read:org_audit` or `read:compliance_org_data` key bound to the parent organization can do so in any organization under that parent with access to the API, by passing `organization_id`.

Nor is there a dependable trail: the Compliance API Activity Feed can record these downloads, but a record is not guaranteed. API keys should not be shared, so the developer runs the listing and sends the freelancer the output.